Leave the workspace out of the URL when fetching Safety Cases through Claude Models on Google Cloud (Anthropic managed). The correct starting point is the form of the base URL that has no workspace in it, followed by a path such as `/v1/compliance/review/cases`. Authentication uses Google Cloud credentials instead of Claude API credentials. These are the request rules on that platform for the Safety Cases API, a beta part of the Compliance API.